# Memo to a new engineer: our single-tenant deployments and the API key

Welcome to the team. Each of our single-tenant deployments calls Claude with one customer's OAuth access token, issued through Linked billing. That feature is part of Claude Platform OAuth, which is in beta and can change. The token can bill only its own customer, which is why we use it for code we don't fully control. Here is how we keep it that way on hosts where `ANTHROPIC_API_KEY` might appear.

**Hand the token to the client directly.** Pass it as the Anthropic SDK client's authentication token when you build the client, and the client sends nothing but the token. Don't leave the client to find it in `ANTHROPIC_AUTH_TOKEN`: if the API key variable is also set, that client sends the key instead.

**Never send two credentials.** Some other clients can attach both. The key then takes precedence, and the request is no longer tied to the customer. On the Models endpoints, a request with both can be refused. In raw HTTP, use the `Authorization` header with a bearer token and omit `x-api-key`.

**Keep the guard on every request.** We unset the key where we can, and we also send the `anthropic-user-profile-id` header, `billing_policy` with `bill_to: "user_profile"`, and the beta header `user-profiles-billing-2026-10-01`. All three go together.

**Know what the guard buys.** Suppose the key slips out anyway. With the profile header and `bill_to: "user_profile"` on the request, it fails or it bills the customer named in the header. Drop `bill_to` and keep the header, or drop both, and Anthropic bills us. In review, please reject any change that removes `billing_policy` on the grounds that the header already identifies the customer.